Film festival submissions eat up a small studio's week: each festival has a web form with deadlines, categories and a synopsis box. The studio's developer has heard that Claude can operate a screen and starts pricing a full desktop machine whose only job would be to show those forms.

Claude Platform has two tools in this area. The computer use tool (`computer_toolset_20260801`) gives Claude screenshots with mouse and keyboard control of a desktop environment. The browser use tool has member tools that read and act on the webpage itself, and it doesn't need a full desktop environment.

Since every step of this job stays inside webpages, the browser use tool is the closer fit, and the desktop machine can come off the budget. The computer use tool would be the one to consider if the studio later wanted Claude to operate its desktop programs.